**`interactive` combined with `inferenceVertexWorkforceAudience`**

`inferenceCredentialKind: "interactive"` received a temporary special reading for Vertex on third-party (3P) deployments in Claude Desktop v1.40609.0 (2026-08-27). When it was set together with `inferenceVertexWorkforceAudience` and without `inferenceVertexOAuthClientId`, the app still treated the configuration as Workforce Identity until October 7, 2026. After that date the same combination was to mean Google sign-in, so administrators who intended Workforce Identity had to set `workforce` explicitly.